**Claude Code metrics over cURL: which header carries the key?**

*I was about to send an Authorization header out of habit. What does a correct call to the Claude Code Analytics API look like?*

Put the key in the `x-api-key` header. The credential is a Console Admin API key, which an organization admin creates in the Claude Console. A cURL request looks like this:

```bash
curl "https://api.anthropic.com/v1/organizations/usage_report/claude_code?starting_at=2025-09-08" \
  -H "anthropic-version: 2026-10-21" \
  -H "x-api-key: $ANTHROPIC_ADMIN_KEY"
```

The path is `/v1/organizations/usage_report/claude_code`, and the example gives the `starting_at` query parameter the date `2025-09-08`. Alongside the key, the request sends an `anthropic-version` header set to `2026-10-21`. Export your Console Admin API key as the `ANTHROPIC_ADMIN_KEY` environment variable before running the command.